**Why an "ask a human" tool is not a gate in Claude Managed Agents**

Picture a custom tool that asks a manager whether a refund may be issued, next to a second tool that issues refunds. In a Claude Managed Agents session with async tools, the first tool blocks nothing else: while the manager thinks, the agent keeps working and may accomplish the goal some other way. Approvals there pause one call, not the agent. The check therefore has to sit on the action itself, either in the code you wrote to issue the refund, which confirms the approval first, or through `always_ask` on the refund tool.